**Two occasions for refreshing the keys behind Managed Agents grants**

A verifier's stored copy of the signing keys can fall out of date, because Anthropic rotates the keys it uses to sign workload authorization grants, the beta JWTs that let Claude Managed Agents obtain access tokens for an MCP server. Two occasions call for a fresh download from the issuer's `jwks_uri`. The first is routine: reload on a regular basis. The second depends on the grant itself: reload whenever its header carries a key identifier you don't recognize, which is the `kid` value.